Analysts at a sports-statistics company want Claude in Slack to look at code without changing it. Their list has a scoring library on github.com, "everything in the archive organization", and a legacy importer on the company's GitHub Enterprise host. A PHP developer has to sort out which requests can be met.

Look-only access lives in a Claude Tag Bundle's read-only list, `read_only_repositories` (`readOnlyRepositories` in Java and PHP, `ReadOnlyRepositories` in C# and Go). It takes a single entry form, `owner/repo`, naming one repository on github.com.

The scoring library fits. The archive can't be a wildcard such as `owner/*`, so each of its github.com repositories needs its own entry. The importer can't go in this list, because GitHub Enterprise entries belong to the write access list only. The Claude Tag API is a beta for Claude Enterprise organizations only.